The supplier-caused flag contract, `shared/contracts/supplier-caused-flag.md` in Anthropic's Claude for Manufacturing plugin, governs the flag that the `root-cause-capa` skill raises when purchased material is the leading candidate cause of a nonconformance. Two fields are mandatory in it: `evidence_against` and `competing_candidates`. They are required even when the determination is confident. The skill gives the reason directly: a supplier is never to be accused on half the picture.